A developer calling Claude on Amazon Bedrock can supply a stop sequence, and generation ends when Claude encounters it. To tell this outcome apart from a natural finish, a tool request or the output limit, the application looks at the `stopReason` field of the response. An ending triggered by the developer's own sequence is labeled "stop_sequence" there.